Managing calendars, scheduling meetings, drafting email replies, handling routine expense reports and testing new website features were five tasks where Anthropic said it had seen appreciable improvements internally. The claim, made in its August 25, 2025 announcement, concerned use within Anthropic of early versions of Claude in Chrome, the extension that lets Claude act in a browser.